**A disabled key and no claude.ai login**

If the key in `ANTHROPIC_API_KEY` belongs to a disabled organization and Claude Code finds no claude.ai login, it has nothing to fall back to. Swapping in a key from an active Console organization solves this, and it is the step to take in bare mode. Otherwise, you can also unset the variable in the shell and sign in with `/login` during a session. Claude Code signals this case with `Your ANTHROPIC_API_KEY belongs to a disabled organization · Update or unset the environment variable`.